**Q: I'm new here. Which Managed Agents tool finds files by name, and what order do the results come back in?**

That's the `glob` tool of the `agent_toolset_20260401` toolset in Anthropic's beta Managed Agents API. It returns the paths that match a pattern, newest first. The pattern goes in the `pattern` field, a string written as a doublestar glob, the wildcard syntax seen in `**/*.go`:

```json
{"pattern": "**/*.go"}
```

One condition applies to how the pattern is written. Absolute patterns are permitted only when the runner, the side whose working directory the tool searches by default, is configured to allow them. The payload type for this tool is `BetaManagedAgentsAgentToolset20260401GlobInput`.